The `--font` flag of `quickdesign video subtitle` sets the caption typeface and should receive only the name of a Google Font, such as Montserrat, Inter, Poppins or Bebas Neue. According to the QuickDesign skill in the anthropics/claude-plugins-community repository, fal, the service behind the subtitle endpoint, pulls fonts from fonts.google.com only. If a user wants a custom font, the skill has Claude fall back to a similar Google Font.

```bash
quickdesign video subtitle ./final.mp4 \
  --style tiktok \
  --font Poppins \
  -o ./final-custom.mp4 --wait
```